**Q: Quick sanity check. If I ask Wolfram Alpha's LLM API a narrow question, it just returns the narrow answer, right?**

Don't count on it. The Claude Cookbook recipe "Using the Wolfram Alpha LLM API as a tool with Claude" (April 3, 2024), which calls Claude through the Anthropic Python SDK, shows the opposite. The query was "What are the 5 largest countries in the world by population?" The ranked list did come back under "Result:", but the same text also held sections on names, flags, locations, geographic properties, demographics, capital cities, economic properties, employment, the UN Human Development Index and Wikipedia page hits history. Because the recipe forwards the API's full response text to Claude as the tool result, every one of those extra sections became part of the second request to Claude.